A shipping broker's quoting agent on Claude Opus 5.6 is being moved between cloud setups, and conversations seem to lose their reasoning after some moves but not others.

Under preserved thinking, thinking blocks from Claude Fable 5.2, Mythos 5.2, Opus 5.6, Sonnet 5.6, Sonnet 5.5, and Haiku 5.5 work only in the account that produced them or a linked one. Elsewhere the API drops them unbilled, without failing the request. What "account" means varies:

| Platform | Account |
| --- | --- |
| Amazon Bedrock | AWS account |
| Claude Models on Google Cloud (Google managed) | Google Cloud project |
| Claude API, Claude Platform on AWS, Claude Models on Google Cloud (Anthropic managed), Microsoft Foundry | Organization |

The two AWS options differ, as do the two Google Cloud ones, so the broker should identify the exact platform first. After any move, keep sending the full history.